**My manager wants a dollar figure before I run our full Claude eval. How should I present it?**

Show the formula along with the total, because the formula makes the assumptions inspectable. Measure the per-case cost C in the pilot (the small trial run), with its low and high values, then compute:

```
Full run = N cases × R reps × $C ~ $Y (range $Ylo-$Yhi), ~Z minutes
```

Here R is the number of repetitions per case. Include the pilot's case count, its median input and output tokens with their range, and the model prices used.

The approved case and rep counts are what you run; if either changes, redo the estimate and present it again. After the full run completes, replace the projection with the measured cost wherever it was written down.